**Upload refusals on the create-plugin and create-version endpoints**

`POST /v1/organizations/plugins` and `POST /v1/organizations/plugins/{plugin_id}/versions` upload a new plugin and a new version through the Plugins API for Claude Enterprise organizations. If an upload breaks one of the upload requirements, the server returns `400` and stores no plugin or version, unless the particular rule specifies another outcome. That response carries no `error_code`. Its `message` describes what is wrong but might omit some problems. The server also runs checks beyond the published rules, so a compliant upload can still be refused.